A caterer locks up at nine, and the wedding inquiries tend to arrive an hour later through her website, email, or chat. She wants them handled before she wakes up. The `/speed-to-lead` workflow in Claude for Small Business, Anthropic's plugin for the Claude Cowork desktop app, is built for inbound leads like these. She can type `/speed-to-lead` or ask "answer new leads as they come in," and it becomes a standing workflow on a schedule she sets.

When an inquiry arrives, Claude qualifies it, drafts a reply offering two real openings from her calendar, and logs it to her CRM, the system where she tracks customers. What she finds in the morning depends on her choice. If she has let the workflow run on its own, the lead can already be booked. Otherwise the reply is waiting for her OK.